Deploy decisions are the standard that an eval of a Claude-powered app is built to meet. An eval here means a set of input examples, a way to run the app on each one and a way to grade each output. When Claude constructs one through the `claude-api` skill's `/claude-api build-eval` command, its job is to produce something whose results a team could use in choosing whether a change, such as a rewritten prompt, goes out.